Because a business pulse is something an owner scans rather than files away, an HTML visual artifact is both its default format and the choice when the preference is "best for skill." A markdown file is never the default. To pick the format, Claude checks `Output preference` in the `## Business context` block, then delivers the full page alongside the chat version of the pulse and not in place of it. This delivery step belongs to business-pulse, a skill in Anthropic's small-business plugin (anthropics/knowledge-work-plugins).